**What does Anthropic's prompt-improvement example change?**

Anthropic's AI agents solutions page starts from a short prompt that classifies customer support tickets and adds one request: "Please include a rationale for the classification." The improved version is longer and structured. It opens with a role, "You are an AI assistant specialized in classifying customer support tickets," and wraps each template variable in XML tags:

```
<category_list>
{{CATEGORY_LIST}}
</category_list>

<ticket_content>
{{TICKET_CONTENT}}
</ticket_content>
```

After the inputs, it lists steps: read and analyze the ticket carefully, consider how it relates to each category, choose the most appropriate category, and give a detailed explanation of the reasoning.